Two multipliers, 1.25 and 2.00, are applied to a model's input token price in the Claude Cookbook notebook "Cost Optimization on the Claude API." The 1.25 factor prices 5-minute prompt cache writes, and the 2.00 factor prices 1-hour cache writes. For `claude-opus-5` at $5 per million input tokens, that works out to $6.25 and $10 per million tokens written. These values reflect list prices on August 9, 2026 and may change.